The `@` sign and the date both disappear when a Google managed deployment of Claude Models on Google Cloud upgrades from Claude Haiku 4.5, whose ID there is `claude-haiku-4-5@20251001`. The Anthropic managed version loses its date too, leaving `claude-haiku-4-5-20251001` behind. Microsoft Foundry and Claude Platform on AWS start from the undated `claude-haiku-4-5`. All four end on the same Claude Haiku 5.5 identifier:

```text
claude-haiku-5-5
```